# A pairing session: two developers read Claude's Python vision sample

Ines and Tomas were adding photo questions to a hiking app built on Claude's Messages API with the Python SDK. They started from Anthropic's vision sample, which calls `claude-opus-5-6`.

**Tomas:** There's setup before any call to Claude. What is it for?

```python
import base64
import httpx2

image_url = "https://platform.claude.com/docs/images/vision-example.jpg"
image_media_type = "image/jpeg"
image_data = base64.standard_b64encode(httpx2.get(image_url).content).decode("utf-8")
```

**Ines:** Read the last line from the inside out. `httpx2.get(image_url).content` fetches the raw bytes. `base64.standard_b64encode` encodes them. Then `.decode("utf-8")` turns the encoded result into a string, which becomes the `data` value in the image block's `source` object.

**Tomas:** And `source` is the part of the block that says how the picture is delivered?

**Ines:** Yes. Its `type` is `base64` for inline data like this.

**Tomas:** The sample then asks about the identical picture again, this time with a `url` source. Do we need both calls?

**Ines:** No. Those are two independent requests, base64 first and URL second, shown as alternative options. Our app should settle on a single source type and make a single request.

**Tomas:** Suppose we upload our trail maps through the Files API instead. Would we still run that encoding line?

**Ines:** That line prepares the `base64` option. A picture uploaded through the Files API has a source type of its own, `file`, which references the upload. So we have three candidates: `base64`, `url` and `file`.

**Tomas:** Then for the maps I'll write down `file`, and one request per question.